**Would switching models get me out of beta?**

Question: We're on `claude-sonnet-4-6` and use memory stores with sandboxes we host ourselves. A coworker thinks the beta label only applies to the newest models like `claude-opus-5-6`. True?

Answer: No. Memory stores in self-hosted sandboxes are in beta on every model, so `claude-sonnet-4-6` and `claude-opus-5-6` have the same status, and changing the session's model won't alter it. The feature is available on the Claude API as part of the Managed Agents API, and it requires the beta header `managed-agents-2026-04-01`. On a self-hosted environment, your own worker process downloads each store into the sandbox and syncs the agent's changes back, instead of Anthropic's infrastructure doing it.